**Wasn't the cloud-session gap closed on November 9?**

*I thought Cowork connector data in the Claude Enterprise Analytics API was sorted from November 9, 2026. Yet `distinct_user_count` per connector looks tiny for late November.*

November 9 applies to `connectors_used_count`. Three other numbers omit most connector use in Cowork cloud sessions (those run in Anthropic-managed environments) for dates before December 14, 2026:

- `distinct_connectors_used_count` in user activity, in `cowork_metrics` and `chat_cowork_unified_metrics.sessions`
- `distinct_user_count` for each connector in connector usage
- `unclassified_call_count` for each connector in connector usage

That is also how a user can show connector calls alongside zero distinct connectors on one day. Those dates are not restated, and under customer-managed encryption keys or some other data-handling restrictions the three numbers can be low on any date.